Amara extracts invoice fields with Claude and loads them into a database from a Ruby script. An older tutorial told her to describe the reply's format in `output_format`, while a teammate's newer code puts it in `output_config`. She wants to know which one to follow.

Both relate to Structured Outputs, and the history of the Anthropic Ruby SDK (anthropic-sdk-ruby) explains the difference. Version 1.15.0 (2025-11-14) added support for the structured outputs beta. Version 1.17.0 (2026-01-29) then added support for Structured Outputs in the Messages API and migrated to sending the message format in `output_config` rather than `output_format`.

Her teammate's code reflects the newer arrangement. On 1.17.0 or later, Amara should send the format in `output_config`; the tutorial's `output_format` is the name from before that migration.